During code review, Tomasz notices that a colleague added a timer that sends an "are you still there?" message from their meeting client to Zoom's server. He suspects the roles are reversed and wants to check before approving.

He is right. In Zoom RTMS the server starts the heartbeat, the ping-and-pong exchange between the two ends. The RTMS data-types reference in the partner-built Zoom plugin for Claude lists message type 12, KEEP_ALIVE_REQ, as the heartbeat ping going from server to client, and type 13, KEEP_ALIVE_RESP, as the heartbeat pong going from client to server. Both belong to the RTMS_MESSAGE_TYPE enum, which numbers every message kind. The client's job is to recognize an incoming 12 and answer with a 13, so Tomasz asks his colleague to replace the timer with a handler that replies.